**Q: Our in-house legal team has never written an AI policy. A colleague said the policy-starter skill in claude-for-legal suggests leaving out things like enforcement and the glossary the first time around. Is that true?**

Your colleague is right. For a law firm or in-house legal team that has never had an AI policy, the policy-starter skill in Anthropic's ai-governance-legal plugin names a default starter pack of six of its ten checklist sections: 1, 2, 3, 4, 5 and 9. Those are Scope, Permitted and prohibited uses, Approval and review, Disclosure, Data handling, and Review cadence and ownership. The skill suggests skipping the other four for v1, meaning Training and certification, Incidents and reporting, Enforcement, and Glossary. The starter pack is a default, and the user still picks the sections.